During grant season, writers at a conservation charity reach their Claude Enterprise caps and file requests for more. The finance lead would like a morning digest of those requests, with a reply that grants or declines each one.

The Spend Limits API supports the whole loop through two scopes on an Enterprise Admin API key. The digest uses `read:spend_limits`, which reads members' increase requests and the spend limit that applies to each member. The reply handler uses `write:spend_limits`, which approves or denies increase requests. The same write scope sets or clears per-user spend limits, so a limit set for one writer can be cleared when the season ends.

A digest-only version could run with the read scope alone. The full tool needs both, because `write:spend_limits` doesn't cover read endpoints. Only the primary owner can select them.